**`?tab=history` on the Workload identity page**

`https://platform.claude.com/keys/workload-identity?tab=history` opens the authentication history page of the Claude Console. It is the place to read the deny reason after a Workload Identity Federation (WIF) token exchange fails. The page is needed because the API response is opaque: the caller gets a `401` `authentication_error` with the message `Authentication failed`, and that response does not say which check refused the token. The same lookup applies to AWS workloads using STS-issued tokens and to EKS pods using projected tokens.